**Migration note: moving a cost report to a parent organization's key**

A reporting script that worked with one organization's Analytics API key can start failing once it uses a parent organization's key. This note covers Usage and Cost Analytics API reports by project and project tag, which are in beta under the header `analytics-usage-cost-2026-08-24`. If the script uses an SDK or the `ant` CLI, update to the latest version before you investigate anything else.

**Requests by project tag can't move.** A parent organization's key gets a `400` error for any request that groups or filters by project tag. Keep running those requests with each child organization's own Analytics API key. A child organization also needs access to project tags, because an organization without it receives `400` as well.

**Requests by project can move, with a condition.** The parent key can group or filter by project, but the request returns `400` if any organization that it reads lacks access to project tags. Suppose that the parent has three children and one of them lacks access. List the other two in the organization parameter:

| Client | Parameter |
| --- | --- |
| API name | `organization_ids` |
| curl | `organization_ids[]` |
| Java | `organizationIds` |
| PHP | `organizationIDs` |
| C# | `OrganizationIds` |
| Go | `OrganizationIDs` |

Listing them removes this cause of the error. The remaining rules for parent organizations still apply.

**Watch the filter size while you consolidate.** It's tempting to merge every child's cost codes into one shared filter list. A single request accepts no more than 20 tag values in total, and a longer list returns `400`. Send fewer values in each request: a list of 45 values needs at least three requests.